**Q: Looking through the failed cases in my Claude app's eval, some never finished, some were declined, and some are plain wrong answers. How do I report that mix after `/claude-api hillclimb`?**

Break it into a failure taxonomy, meaning a separate count for each cause of a zero score. The final report of a `/claude-api hillclimb` run uses these classes:

- refusals
- harness or serving errors
- timeouts
- genuine capability misses

Your unfinished cases belong under timeouts or under harness and serving errors, depending on what stopped them. The declined ones are refusals, and only the wrong answers count as capability misses. One combined failure rate hides this breakdown, so include the taxonomy whenever the zeros have mixed causes.